A DevOps engineer notices that two AI security scans of the same service disagree, and suspects they weren't looking at identical software.

Anthropic's advice in "Using LLMs to secure source code" (May 27, 2026) is to pin as much as possible in the scanning sandbox so every run uses the same code in the same environment: image tags, commit SHAs, dependencies and build commands. Cache a local copy so the build needs no network, and aim for a durable container that multiple testing loops can just load.

Anthropic recounts one team whose scan flagged a vulnerability that existed only because the agent downloaded an older library version than the one deployed. An engineer reading the transcript spotted the different dependency. That team now builds Docker containers with dependencies pinned to match production, so the finding agent and the verification agent work on the same artifacts an attacker would.